An architect, Ingrid, regenerated the business rules of a shipping system after the plan was written. She wants to know which other documents have fallen out of date.

The `modernize-status` command of the Code Modernization plugin for Claude Code flags any artifact older than one it derives from:

- A brief (the plan, `MODERNIZATION_BRIEF.md`) older than `ASSESSMENT.md`, `topology.json` or `BUSINESS_RULES.md` no longer reflects discovery: rerun `brief`.
- An uplift's brief older than `DELTA_CATALOG.md`, or with no catalog, had its phase order decided without the version deltas: rerun `brief`.
- `TOPOLOGY.html` older than `topology.json`: rerun the render step of `map`.
- A `TRANSFORMATION_NOTES.md` older than `BUSINESS_RULES.md` means the module may not implement the latest rules, and Claude is told to list which modules.

Ingrid's change triggers the first case and possibly the last.